**Q: How do I change the retry count in Anthropic's Python SDK, or turn retries off completely?**

Use `max_retries`, whose default is 2. You can set it on the client when you create it, or for a single Claude API call through `with_options()`, which overrides settings without mutating the client. A value of `0` disables retries.

```python
import anthropic

client = anthropic.Anthropic(max_retries=0)  # retries disabled

client.with_options(max_retries=5).messages.create(
    model="claude-opus-5-6",
    max_tokens=1024,
    messages=[{"role": "user", "content": "Hello"}],
)
```

In this example the client does not retry by default, while that one call may retry up to 5 times. The client's own setting stays at `0` afterward.